# The Configure page of a Claude Tag channel

Claude Tag, Claude in Slack, gives each channel a settings page on claude.ai called the Configure page. Two routes lead to it from Slack. Every reply Claude posts in the channel carries a **Configure** link in its footer, and a member who sends `@Claude !configure` in the channel gets a link in return. Editing is open to any person in the channel who belongs to the Claude organization as well, except where an admin has restricted editing to admins.

The **Channel instructions** field is the place for standing guidance. Text in this field outranks channel memory, the facts Claude saves as it works in the channel. A team convention such as a fixed report layout therefore takes priority over a remembered fact when it is written here.

Some of the page is for reading. The **Tools and access** tab shows the channel's resolved access: the connections Claude has in the channel and any allowed domains. Members see these two lists but have no way to change them on that tab. The **Scheduled tasks** tab shows the channel's routines, the work Claude does on a schedule, and gives the schedule, status, and last run of each.

The Enterprise plan adds a role with wider control of the same page, the channel manager. An Owner can name channel managers for a channel. A Claude Tag admin can name them too, provided that admin's role also has **Identity & Access** set to **Can manage**. From the Configure page, a channel manager sets the channel's default model, repositories, connections, and plugins.